Every session of Noor's hosted spreadsheet assistant begins with a startup script that downloads the same three how-to folders her team wrote, and a failed download leaves the assistant without them. The folders change only when the product itself ships a new version.

These folders are built-in Agent Skills: directories with a `SKILL.md` file that are bundled with the agent itself. For a cloud-hosted or sandboxed agent, built-in skills can be packaged as static assets within the agent's deployment artifact. That makes them available in every session without external fetching.

Noor removes the download step and adds the three skill directories to the artifact that she deploys. Parsing, disclosure to the model and activation work the same afterward. Skills that belong to individual users or to an organization aren't in the sandbox, so those still need provisioning from an external source.